An engineer at a property management firm is asked to set up API funding for a maintenance-ticket classifier. The firm has a Claude Team plan, where he is an ordinary member, though he is an Admin in the company's Claude Console organization. He wants to know whether he can claim the plan's monthly Claude API credits himself.

Claiming takes two roles held together. On the Claude plan, the person must be the subscriber for Max or Ultra, or a Primary Owner or Owner for Team. In the Console organization, that person must have the Admin or Billing role.

The engineer meets only the Console half, so a Team Owner who also holds Admin or Billing in the Console should make the claim. Had the firm lacked a Console organization, one could be created beforehand at platform.claude.com or during the claim flow.